**The material I need Claude to search won't fit in one context window. How should I structure the job, and which model should coordinate?**

Divide it into parts and assign each part its own session or its own subagent. Anthropic compared these approaches on an internal defect-search benchmark. Claude Opus 5.5 orchestrating Claude Sonnet 5.5 subagents scored about the same as running one Claude Opus 5.5 session per part at default effort, and it cost about a third less.

Moving the coordinator up a tier didn't help there: with Claude Fable 5.2 replacing Claude Opus 5.5 as orchestrator, cost rose 19% for about the same score. You can build the subagent version with multiagent orchestration in Claude Managed Agents.